**Q: Would `Acme_Google_Claude` pass as the `bucket_name` when registering Google Cloud customer-owned storage with Anthropic?**

No. For Enterprise Frontier Safeguards (beta), the `bucket_name` in the `provider_config` of a Google Cloud External Storage (Anthropic's record of your bucket) may use only lowercase letters, digits and hyphens, so the capitals and underscores are out. Rewriting it as `acme-google-claude` still fails, because the name can't contain `google`. It can't start with `goog` either.

The remaining rules: the name is 3 to 63 characters long, and its first and last characters must each be a letter or digit. It also has to be a new name, since the Terraform file that you download from the Claude Console is what creates the bucket. A name like `acme-claude-retention` has a valid format.